Jonas builds machine learning pipelines in VS Code with a Python virtual environment, an isolated interpreter and set of packages for one project. When Claude Code ran `pip` for him, he worried about packages landing in the wrong interpreter, so he began every request with a reminder to activate the environment first.

The Claude Code VS Code extension took over that step in version 2.1.21, released January 28, 2026. The release added automatic Python virtual environment activation, ensuring that `python` and `pip` commands use the correct interpreter.

The behavior is configurable through this setting:

```
claudeCode.usePythonEnvironment
```

The addition was specific to Claude Code in VS Code. Working there on 2.1.21 or later, Jonas can drop his reminder, and he can adjust `claudeCode.usePythonEnvironment` if he wants to change the behavior.